An operations lead at a research boutique is writing a tip sheet for colleagues who keep asking how to phrase a request when they want Claude to prepare them for a company's upcoming results. The answer is in the description of the `earnings-preview` skill, in the `earnings-reviewer` plugin of Anthropic's anthropics/financial-services repository. The skill lists the phrases that it triggers on:

- "earnings preview"
- "what to watch for [company] earnings"
- "pre-earnings"
- "earnings setup"
- "preview Q[X] for [company]"

The bracketed parts are placeholders for a company name and a quarter number. A colleague who wants a look at a third quarter would fill in the last pattern with Q3 and the company's name. These phrases all point to the period before the report, which is when the skill is meant to be used.